**Q: We already run a workforce identity pool. Can Claude Tag reuse it, and does the pool have to be in the same project as our storage buckets?**

Workforce identity pools aren't supported for a Claude Tag Google Cloud identity connection. You need a workload identity pool with a provider in it. The pool can live in any Google Cloud project, and that project doesn't have to own the resources Claude will use.

Beyond the pool and provider, you must be able to grant IAM roles on the resources Claude will work with. You should also know which Google API hosts Claude will call, for example `storage.googleapis.com`. On the Claude side, connecting the identity requires an organization Owner or an admin with full Claude Tag management permission.